A marketing operations manager needs two different things for his department: a view where colleagues can interactively dig into campaign numbers, and a freely arranged summary page with headline figures and one unusual custom chart. Rill has a dashboard type for each, and the Rill plugin in the Claude marketplace assigns a skill to each type. The rill-explore skill covers interactive explore dashboards, which suit the first need. The rill-canvas skill covers free-form canvas dashboards with charts, KPIs (key performance indicators) and custom Vega-Lite visualizations, which suit the second, including the custom chart. Both skills load automatically when he works on Rill project files. A direct request also works; the plugin's listing suggests a prompt such as "Build a canvas dashboard summarizing sales by region".